Is a reply with no tool call acceptable? That question selects the setting for turning off parallel tool calls in a Claude API request. If plain text is fine, use `tool_choice` type `auto` with `disable_parallel_tool_use: true`, which allows at most one call. If a call has to happen, use `any` or `tool` with the same flag, which yields exactly one. On a model without forced tool use, those two types fail with a 400 error, and the request should allow at most one call through `auto` instead.